The first response from the Kotlin client in the Model Context Protocol (MCP) "Build an MCP client" tutorial might take up to 30 seconds. The delay is normal: during that time the MCP server initializes, Claude processes the query and tools are executed. The process should not be interrupted during this initial wait. Later responses are typically faster.